**Worked example: an admin moves off `sessionRetentionHold` before December 17, 2026**

Suppose an admin runs Claude Desktop on a third-party cloud with Suspend session deletion (`sessionRetentionHold`) in use. The main configuration sets three retention periods: `chatSessionRetentionDays`, `coworkSessionRetentionDays` and `codeSessionRetentionDays`. There are also two per-group policies. Policy A sets `coworkSessionRetentionDays`, and Policy B sets none of the three. Anthropic has said the setting stops working on December 17, 2026, and the admin wants to keep the idle sessions it has kept.

First, the admin sets all three periods to 3,650 days in the main configuration. Policy A needs the same change, because Anthropic's instructions cover each per-group policy that sets any of the three. Policy B sets none of them, so it falls outside that instruction.

Next, the admin waits until devices have the 3,650-day periods. Removing `sessionRetentionHold` is the second step, and it comes only after that point.

Had the admin done nothing by 12 pm PT on December 17, the kept idle sessions would be deleted for good. Chats would go together with their files, Cowork tasks together with their uploads and outputs, and Code sessions together with their conversation. Projects, memory and uncommitted work in a chosen folder would stay.